**My MCP server runs at `https://localhost` with a self-signed cert. I trusted the cert in my browser, yet the MCP Inspector web UI only shows a vague fetch error. Shouldn't that have fixed it?**

It won't, because the browser is not what connects to your server. Every MCP Inspector client makes its connections from Node, and that includes the web client, whose backend does the connecting. Your browser's trust settings play no part.

A generic fetch error is the typical symptom when a server presents a self-signed or privately issued certificate. The fix belongs on the Node side, preferably by pointing `NODE_EXTRA_CA_CERTS` at a PEM file that holds the issuing CA certificate or the self-signed certificate itself:

```bash
NODE_EXTRA_CA_CERTS=./localhost-cert.pem mcp-inspector --web
```

Node reads that file once at startup.